During harvest, an orchard cooperative's staff ask Claude about cold-storage space all day, and one server carries those requests to the co-op's internal tools. Whenever that server reboots, the answers stop. The developer also expects to replace the machine after the season.

Both needs are met by running the co-op's Claude Enterprise MCP (Model Context Protocol) tunnel in more than one place. A single tunnel can run on several clusters or hosts, and each of them has its own install of the tunnel stack. With a second install, the tunnel keeps serving when one cluster or host stops. For the hardware swap, the developer adds an install on the new machine and then removes the old one. Every install needs the same routes, and all installs together may run at most three tunnel clients, one for each pod or host.